# Worked example: giving Claude Tag its first tools

Priya is an Owner of a Claude organization on a Team plan, and she has just launched Claude Tag, the version of Claude that people tag in Slack channels. She wants it to do the analytics channel's shared work in BigQuery and Google Drive. Setup never asked about either one, because Claude Tag's other tools are added after launch.

Her own logins are not what the channel will use. Claude Tag works in each tool as itself, and it can't do a channel's shared work in a tool until it has an account there. A teammate's personal connector (a tool on that teammate's own claude.ai account) could still handle that teammate's requests, once they allow it.

Priya follows four sub-steps and takes one tool from start to finish before beginning the second:

1. She creates an email address for Claude Tag. This is the usual form of its account. Some tools that don't support email accounts offer a service account that serves the same purpose.
2. She invites Claude Tag to the tool as she would a new hire, scoped to only what it needs.
3. She creates an API key in the tool as Claude Tag.
4. On the Claude Tag page, under `Claude’s access`, she opens the `Claude’s connectors` tab and adds the key.

Before step 4 she pauses. The first key for a service is on in every channel the moment it is saved, not just in the analytics channel, so she rechecks how narrowly the account is scoped.

Despite its name, the `Claude’s connectors` tab lists connections, which are Claude Tag's own sign-ins. Each action through them is recorded under Claude Tag's name for audit and revocation.